**Where the bearer token goes for a tunneled server**

A bearer token or OAuth credential that your private Model Context Protocol (MCP) server expects still has to come from you after the server is placed behind an MCP tunnel. On Claude Platform, where tunnels are a research preview, server authentication is independent of the tunnel, which carries encrypted traffic but never signs in, whether the caller is Claude Managed Agents or the Messages API. Supply credentials the usual way for MCP servers; in the MCP connector's `mcp_servers` entries, the option is `authorization_token`.